**Worked example: egress check values for a runner pod in Kubernetes**

A team runs self-hosted Claude Code runners as Kubernetes pods behind the self-hosted Agent Proxy, which is in public beta. They want to test the egress rule, the policy that restricts what those pods can reach, by running `egress-check.sh` in a throwaway pod named `egress-check`.

Three values can be gathered ahead of time. The team looks up `API_IP`, the Anthropic API's address, on another machine. `DNS_IP` is the cluster's DNS service; on a VM it would be the upstream resolver. `UPSTREAM` is the IPv4 address and port of an internal host that their sessions call.

`NODE` has to wait. For a pod or container it is set before each run, once that pod or container is running. It lists the addresses of the node or host, including every IPv6 address there except `::1`, with no prefix lengths, and ends with an open port.

The pod lands on a node with the addresses `10.0.0.5`, `fd00::5` and `fe80::1`, and port 10250 is open. Each `fe80::` address must end in `%` plus the interface name of the pod, here `eth0`:

```bash
NODE='10.0.0.5 fd00::5 fe80::1%eth0 10250'
KUBE_API='<kubernetes-api-ip> 443'
LOCAL_SSH=none
```

No other address takes an interface suffix, and the interface has to exist where the script runs. Writing `fd00::5%eth0`, or naming an interface the pod lacks, ends the script with status 2.

`LOCAL_SSH` is `none` because the check runs in a pod, and the same holds for a container or a VM without an SSH server. `KUBE_API` gets a real address here and is `none` only outside Kubernetes. `NODE=none` is for a runner directly on a VM.

From a shell with cluster access, the team runs:

```bash
kubectl -n claude-runners exec -i egress-check -- bash -s < egress-check.sh
```